`ant auth print-credentials` connects an `ant` CLI sign-in to cURL requests against the Claude API. Add this header option to each request:

```bash
-H "Authorization: Bearer $(ant auth print-credentials --access-token)"
```

Every run of the command first renews the token if it has expired or is about to expire. A warning that the token couldn't be renewed means that you need to run `ant auth login` again.